A connection to `api.pagespool.com` is made by Pagespool for Litemapy, one of two components bundled in a Claude plugin that produces Minecraft build plans. The other component is named `house-blueprints`. Both belong to House Blueprints for Minecraft, whose marketplace listing on claude.com shows these two items as what the plugin includes.